A project manager has been told that her feature needs a privacy assessment, and she asks what else must happen first and who is responsible for each task.

When the use-case-triage skill of Anthropic's privacy-legal plugin (claude-for-legal repository) reaches PIA REQUIRED or DPIA MANDATORY, it has Claude give a table of conditions before proceeding. PIA means Privacy Impact Assessment and DPIA means data protection impact assessment. The columns are Requirement, Owner and Done?, with a ☐ checkbox in each row.

The template's example conditions and owners are a full-format DPIA (privacy counsel), a legitimate interest assessment if that is the basis (privacy counsel), consultation with the data protection officer (DPO), a vendor data processing agreement (Privacy / Legal), a privacy policy update before launch (privacy counsel), a built and tested consent mechanism (Product), and a data subject rights process covering the new data category (Privacy / Product).